To have `claude-sonnet-5-5` look up biomedical papers from a Python program, the request declares the PubMed server by URL, exposes it as a toolset and turns on the MCP connector beta of the Messages API.

```python
import anthropic

client = anthropic.Anthropic()

response = client.beta.messages.create(
    model="claude-sonnet-5-5",
    max_tokens=4096,
    messages=[{"role": "user", "content": "Find recent studies about immunotherapy for melanoma"}],
    mcp_servers=[{"type": "url", "url": "https://pubmed.mcp.claude.com/mcp", "name": "pubmed"}],
    tools=[{"type": "mcp_toolset", "mcp_server_name": "pubmed"}],
    betas=["mcp-client-2025-11-20"]
)
```

Here the value `"pubmed"` appears as both the server's `name` and the toolset's `mcp_server_name`. All of it is passed to `client.beta.messages.create` in the Anthropic Python SDK.